# Worked Example: Counting Priority Tier Burndown on Claude Opus 4.6

Priority Tier on the Claude API, a legacy tier for organizations with an existing commitment, measures capacity in input and output tokens per minute. Tokens draw that capacity down at burndown rates, which reflect the relative pricing of each token type.

Consider one `claude-opus-4-6` request that does not use US-only inference:

| Token type | Tokens | Rate | Capacity used |
| --- | --- | --- | --- |
| Cache read | 5,000 | 0.1 | 500 |
| Cache write, 5-minute TTL | 800 | 1.25 | 1,000 |
| Cache write, 1-hour TTL | 500 | 2.00 | 1,000 |
| Other input | 400 | 1 | 400 |
| Output | 600 | 1 | 600 |

The request touches 6,700 input tokens but consumes 2,900 tokens of input capacity, plus 600 of output capacity. TTL is the time to live of the cache entry.

A second request to the same model sets `inference_geo: "us"` for US-only inference and uses no cache. It has 1,000 input tokens and 500 output tokens. On Claude 4.6 and later models US-only inference is priced at 1.1x, so both directions count at 1.1 tokens per token: 1,100 of input capacity and 550 of output capacity.

Each request is assigned Priority Tier when the organization has sufficient capacity on both the input and output sides, and it runs at standard tier otherwise. A request that does get Priority Tier also draws on the regular rate limits, and it is declined if serving it would exceed them.